A chat application built on the Messages API gains new messages with every turn, so the last cacheable block keeps changing. As of February 19, 2026, the developer no longer had to reposition cache breakpoints to follow it. One `cache_control` field in the request body told the system to cache whichever cacheable block came last and to advance the cache point as the exchange got longer. Anthropic named this behavior automatic caching and released it for the Claude API and Microsoft Foundry.